**Group disputes in MCP working groups and interest groups**

Disputes inside a working group or interest group of the Model Context Protocol (MCP) project follow the project's rules for Working Groups and Interest Groups. Those rules list certain disputes that go straight to the Core Maintainers, the project-wide technical leadership. They also require that the Core Maintainer designated to resolve a group dispute share no organizational affiliation with the parties.